A support lead at a logistics company receives three tickets in one morning. One developer says `/feedback` is blocked in Claude Code, a second says `/bug` is, and a third says `/share` is. The wording varies slightly and one screenshot shows only a single sentence, so he starts filing them as separate faults.

They can share one cause. When an organization's policy doesn't allow product feedback from Claude Code, `/feedback`, `/bug`, and `/share` all answer with the "is disabled by your organization's policy" message, which names whichever command was typed. It may appear as its first sentence alone or in full:

```text
/feedback is disabled by your organization's policy. To report a bug, open an issue at https://github.com/anthropics/claude-code/issues. Issues are public, so leave out anything confidential.
```

An earlier refusal by the feedback service can also trigger the message for `/feedback` and `/bug`.